Following the Google Cloud guide, Mei set up her company's Claude apps gateway with `sslmode=require` in its database address. A colleague reviewing the setup asks whether the gateway checks that it is really talking to their database.

With `sslmode=require` it doesn't: the connection to Postgres is encrypted, but the certificate isn't verified. Verified TLS takes three changes:

1. Set `sslmode=verify-full` in the `store.postgres_url` value in `gateway.yaml`, the file the gateway reads at boot.
2. Use a host name in that URL that appears in the database's certificate.
3. Add the database's certificate authority (CA) certificate to the file that the `NODE_EXTRA_CA_CERTS` environment variable points to.

Mei had been connecting through an internal alias that the certificate doesn't list, so she switches to a listed host name when she changes the mode.